**Is there a plugin that lets Claude use an actual web browser, and does it have to be the Chrome on my machine?**

There is one, and it is not limited to your own Chrome. Browser Use is a plugin listed in the Claude plugin marketplace at claude.com/marketplace/plugins/browser-use, and its purpose is to give Claude a real browser. The listing names two options for that browser. One is the user's own Chrome, and the other is a Browser Use Cloud browser. Someone who wants Claude to work in their Chrome can take the first route, while the Browser Use Cloud browser is the alternative that the same plugin offers.